To run Claude Haiku 5.5 at its fastest and least expensive level on the Claude API, a developer adjusts the model's main control for speed and cost, which is called effort. The value to use is `low`, passed in `output_config`. This Anthropic Python SDK request to the Messages API applies it:

```python
client = anthropic.Anthropic()

message = client.messages.create(
    model="claude-haiku-5-5",
    max_tokens=1024,
    output_config={"effort": "low"},
    messages=[
        {
            "role": "user",
            "content": "Summarize this customer feedback in 2 sentences: [feedback text]",
        }
    ],
)
```